**The Monday morning customer waits longest**

*Our help widget uses Claude API prompt caching. Traffic dies over quiet periods, and whoever arrives next gets a slow start. Is there a no-cost fix?*

No free one. Three techniques cover the first request after a quiet spell: pre-warming the prompt cache ahead of that request, choosing a longer cache duration (TTL), and sending keep-alives. All three are billed, so write each one's cost next to the seconds it saves and compare them. Pre-warming makes sense only where a user actually sees that first request's wait. Your widget qualifies, since a real customer is watching the delay. A background job that nobody is waiting on would not justify pre-warming.